Pratham's Anytime Testing Machine, a Claude-powered practice assessment system, has a core design principle: teachers review AI-generated feedback, and can refine it, before it reaches students. The principle reflects Pratham's belief that the teacher's role becomes more important when AI enters the classroom. Teachers reported that automated grading frees them to focus on targeted instruction. Pratham AI Lead Sravana Chandra noted, "Teachers feel empowered because they remain the final evaluators who validate AI feedback before it reaches the student."